# How to shorten the Claude API server timeout and handle the stop

The server timeout is the length of time the Claude API works on a single request. Its default is 60 minutes. With Resumable Messages, a beta feature of the Messages API, you can lower the timeout and continue a turn that reaches it.

**1. Set the timeout.** Send the beta header `resumption-2026-10-08` and add the top-level `server_timeout_minutes` field. It accepts an integer from 15 to 60. This fragment of a request body asks for 20 minutes:

```json
{
  "server_timeout_minutes": 20
}
```

**2. Recognize the stop.** With Resumable Messages enabled, reaching the timeout produces a 200 response with `stop_reason: "server_timeout"`. The stop sometimes arrives earlier than the value you set, so read the stop reason instead of timing the request.

**3. Resume if there is a token.** The resumption token is the value that lets a follow-up request continue the turn. Treat a `server_timeout` stop with a token exactly as you treat a `max_tokens` stop. The resuming request may use a different `server_timeout_minutes`, since that field is allowed to change, along with `max_tokens`, `stream`, `service_tier`, and `thread`.

**4. Check for a missing token.** A stop without one has a `resumption` field of type `unavailable` in `stop_details`. The C# and Go SDKs name these `Resumption` and `StopDetails`, and the Java and PHP SDKs use `stopDetails`.

**5. Keep an error path.** A `timeout_error` response still occurs in two cases only: the request has no new output, or the API can't stop it cleanly.